Consider a pipeline in which Claude Opus 4.8 reads a change and lists bugs, and a later stage removes duplicates, verifies the list, or ranks it. That first call should be told in explicit terms to aim for coverage rather than filtering. Dividing the work this way often helps a code-review harness, and the piece being moved out of the finding step is confidence filtering.